"Business hours: Monday-Friday, 9 AM - 5 PM EST" is a line in the general company information of Anthropic's Python insurance chatbot prompt for the Claude API. One sample dialogue shows that fixed fact being turned into a conversational answer. Asked about hours, the assistant restates the weekday 9 AM to 5 PM EST schedule and then asks how else it can help. That dialogue is the second one in the `EXAMPLES` string, tagged `<example 2>`.